**Can I use Opus 4.5 with a thinking budget outside the Claude API?**

*Our service sends `budget_tokens` to Claude Opus 4.5 and Claude Haiku 4.5, and we want to move it to a cloud provider. Which destinations support both?*

Five offerings mark extended thinking through the Messages API as available on both Claude Opus 4.5 and Claude Haiku 4.5:

- Amazon Bedrock (bedrock-runtime)
- Claude Platform on AWS
- Claude Models on Google Cloud (Anthropic managed)
- Claude Models on Google Cloud (Google managed)
- Microsoft Foundry hosted on Anthropic

Extended thinking is the per-request token budget set with `thinking.type: "enabled"`. The other Amazon Bedrock offering and Foundry hosted on Azure would cover only your Claude Haiku 4.5 traffic.